**What to leave out of logs on an Inference hooks server**

General-purpose logs on an AI security server are the wrong place for certain parts of a file frame, the upload request used by the beta file checks in Claude Enterprise's Inference hooks. Personal data can appear in the object identifying the user, in the name given to the upload, and in the file itself. The fields to exclude when logging are, in that order, `actor` at the top level of the frame, then `file_name` and `content` inside the `file` object.